`strict: true`, `input_examples` and a code execution caller in `allowed_callers` are three settings that client toolset entries don't support. The entries concerned are `computer_toolset_20260801` (computer use) and `browser_toolset_20260801` (browser use), and the Claude API answers each setting with an `invalid_request_error`. The caller restriction means programmatic tool calling is unavailable for toolset members. This entry would be rejected:

```json
{
  "type": "browser_toolset_20260801",
  "strict": true
}
```